A drone surveying firm's onboarding tool saves an access token for Claude and receives a service-unavailable reply that doesn't say whether the token landed. The developer sketches a workaround: flag the job, then have a teammate inspect things by hand before anyone tries again.

A plain resend does the job. The Claude Tag API, in beta and offered only to Claude Enterprise organizations, returns status `503` with code `create_outcome_unknown` when it couldn't confirm that it added a credential to a Bundle:

```text
the credential may or may not have been stored; send the request again, which adds no duplicate
```

The tool should send the same request again. If the resend returns `credential_already_exists` (status `409`), the existing credential is usually the one that the first request added, and nothing else needs doing.